**Q: If I say "Treasury Hot and Cold Storage", I assume Claude passes those names straight into the Tres commit call?**

It should not. The tres-data-collection-commit skill in the TRES Finance plugin for Claude Code lets you pick wallets conversationally, with replies like "the three Ethereum ones", "Treasury Hot and Cold Storage" or "IDs 123, 456, 789". Claude is then told to resolve your reply to a list of internal account `id` values and never to call the mutation, the GraphQL call that triggers the commit, with an unresolved name. If Claude cannot confidently resolve a wallet you named, the skill has it ask you to clarify instead of guessing.